**I have a Claude Tag domain entry's ID. What can I do with it?**

*Cleanup job: look at entries, fix some, remove others.*

Everything hangs off the Bundle's URL, `https://api.anthropic.com/v1/organizations/claude_tag/bundles/{bundle_id}`:

```
GET    /domains/{domain_id}
POST   /domains/{domain_id}
DELETE /domains/{domain_id}
GET    /domains
```

The first request reads a single entry. The `POST` updates the entry and returns it. `DELETE` removes it and gives back the ID in `bundle_domain_id`. To find entries in the first place, `GET /domains` returns the Bundle's entries as a paginated list, so your job should handle more than one page. Each call needs an Enterprise Admin API key and the Claude Tag API headers. The Claude Tag API is in beta for Claude Enterprise organizations only.